Completed, Accepted risk and Failed are the three values that an attestation about a security control can carry in claude.ai. Anthropic saves the value next to the control it applies to, the time of attesting, any end date, and the attesting person's account. For an automatic or information-only control, it sometimes also saves a copy of that control's value as it stood at the moment of attesting. All of these items belong to the part of a Security posture attestation known as its fields.